**Q: I'm new to subagents in Claude Code. My plan is to just ask for them in chat for now and leave hooks until later. Is that sensible?**

Yes, that matches Anthropic's advice. Its April 7, 2026 subagents guide calls hooks, which run automatically at points in Claude Code's lifecycle, the most automated approach to subagent orchestration. It says conversational invocation or CLAUDE.md instructions are the better starting point and that hooks come later, as workflows mature. The suggested path is to begin with conversational prompts, notice which requests keep recurring, and build automation as the patterns become clear. The guide also says Claude's automatic invocation of subagents is helpful, but that knowing when to delegate research, parallelize work, and request a fresh perspective produces better results than leaving it to chance.